After adding his star-chart artifact to his Claude profile, an amateur astronomer on an Ultra plan opens Explore and searches for it without luck. The chart passed its safety and policy check and shows on his profile, so he wonders whether he skipped a step.

He didn't. Adding an artifact to a Claude profile, a beta feature on Ultra plans, doesn't put that artifact on Explore. Anthropic may feature it there, but adding it doesn't make that happen. To get the chart in front of his astronomy club now, he can send the artifact's link, since adding it made it public. If his profile is public, he can also share his profile link, which has the form claude.ai/u/your-username.